**`/keybindings`**

`/keybindings` is the Claude Code command for getting started with customizable keyboard shortcuts, a feature added in version 2.1.18. With the feature, users can configure keybindings per context, create chord sequences, and personalize their workflow. Further information is at https://code.claude.com/docs/en/keybindings.

```text
/keybindings
```